**Briefing: the Scandit SDK plugin in the Claude marketplace**

Scandit SDK is the name of a plugin listed in the Claude marketplace, at claude.com/marketplace/plugins/scandit-sdk. It supplies AI agent skills for one job: integrating the Scandit Data Capture SDK. SDK stands for software development kit.

The two names are similar, so it helps to keep them apart. "Scandit Data Capture SDK" is the kit being integrated. "Scandit SDK" is the marketplace plugin whose skills are for that integration work.

The listing describes the plugin this way: "AI agent skills for integrating the Scandit Data Capture SDK — product selection, documentation, and implementation guides for barcode scanning, ID capture, and smart label capture."

That sentence holds two lists of three items each. The first names the kinds of help that the skills cover:

- product selection
- documentation
- implementation guides

The second names the capture areas that the listing mentions:

- barcode scanning
- ID capture
- smart label capture

Both lists are the listing's own account of what the plugin covers.